**Decision guide: choosing how an eval scores and who does the scoring**

Several scoring choices in an eval of a Claude application depend on what the eval is meant to answer. The questions below cover the common forks.

**One score or several?** When an output has properties that vary independently, such as whether it is right, whether it follows the format and whether it is brief, record them as separate metrics like `{correct, formatted, concise}`. A single holistic number is harder to reproduce, harder to calibrate and says little about the cause of a drop. If an LLM judge (a model acting as grader) does the scoring, favour a separate call for each property.

**Mean or worst case?** To learn how good the system is on an ordinary request, average across cases. To learn whether it ever does something rare and costly, such as deleting data or taking an action that cannot be undone, use fail-on-any or worst-case aggregation. Easy cases would otherwise water the dangerous ones down.

**How heavy should penalties be?** Work out what an agent that never attempts the task would score. If penalties for a clumsy attempt exceed the reward for getting it right, inaction becomes the best policy, and the partial credit and penalties need rebalancing.

**Which model should judge?** Avoid the exact model that is under test. Judges tend to prefer outputs that look like their own family's work, a bias called self-preference. For comparisons that come out close, a different family or a small jury is worth considering.

**Can a taste metric be judge-graded at all?** That depends on measured agreement with humans. Compare the judge with independent human labels on a few dozen cases and report the rate. Far below roughly 90% on clear-cut cases, iterate on the judge prompt first. That figure is what gives a cautious owner grounds to trust the metric.